# On-call runbook: Claude requests failing in a CMEK workspace

Use this runbook when an application calling Claude breaks after customer-managed encryption keys (CMEK) were set up. With CMEK, the key lives in the organization's own key management service (KMS), and Anthropic calls that service to use it.

**Step 1. Read the status and error code.**

| Code | Status | Meaning |
| --- | --- | --- |
| `cmek_key_unreachable` | 503 | Anthropic couldn't reach the key |
| `cmek_key_network_blocked` | 400 | Network access controls on the KMS stopped the request |
| `cmek_key_disabled` | 400 | The KMS refused Anthropic's call |

**Step 2. For `cmek_key_unreachable`, retry.** Send the request again shortly. When the failures keep coming, confirm in the KMS that the key is available, or contact Anthropic support.

**Step 3. For `cmek_key_network_blocked`, open the network rules.** The key might be healthy, with a KMS firewall or IP allowlist standing in the way. Allow Anthropic's published IP addresses. If the rules already look right, contact Anthropic support.

**Step 4. For `cmek_key_disabled`, work down this list in order.**

1. Is the key disabled?
2. Was Anthropic's access to the key removed? The setup page for your provider shows the access that Anthropic needs.
3. On AWS KMS, does the key policy list workspaces while omitting this one?
4. On AWS KMS, does an IP condition block Anthropic's outbound IP addresses?

**Step 5. If a single feature stopped working, check the lists.** CMEK turns some features off. Claude Platform has one list of them and Claude Enterprise has another, so consult the list for the product you run.

If none of these steps fits, contact your Anthropic account team.